**Do I have to spell out full paths in my srt settings? I'm new to this and would rather not hardcode my username everywhere.**

No. Anthropic Sandbox Runtime (srt), the tool that enforces filesystem and network restrictions on processes at the OS level, accepts three ways of writing a location in its filesystem configuration, on all platforms. A path can be absolute, such as `/home/user/.ssh`. It can be relative to the current working directory, such as `./src`. It can also use `~`, which srt expands to the user's home directory, so the username never has to appear.

This `~/.srt-settings.json` fragment uses the last two forms:

```json
{
  "filesystem": {
    "denyRead": ["~/.ssh"],
    "allowWrite": ["./src"]
  }
}
```